# Questions and answers: clients and raw HTTP in v1 of the Anthropic Python SDK

These answers apply to projects moving the `anthropic` package from `0.x` to v1.

**My async code reads a `.with_raw_response` result. What changes?**

Calls made through `.with_raw_response` return new response classes in v1. On an async client, all three accessors are awaited method calls, and `.content` is replaced by `read()`:

```python
# response comes from an awaited .with_raw_response call
parsed = await response.parse()   # was response.parse()
text = await response.text()      # was response.text
data = await response.read()      # was response.content
```

**And on the sync client?**

Write `response.text()` where you had `.text`, and `response.read()` where you had `.content`. No `await` is involved.

**How do I send raw bytes with `client.post()`?**

Use `content=b"..."`. The `0.x` low-level methods (`get`, `post`, `put`, `patch`, `delete`) accepted `bytes` in `body=` with a deprecation warning, but v1 always serialises `body=` as JSON. The `content=` argument also takes iterators for streaming uploads.

**Do I still need `httpx_aiohttp` in my requirements?**

No. Drop it, because installing `anthropic[aiohttp]` is enough. The re-export `anthropic.DefaultAioHttpClient` keeps working unchanged.

**Why does `AsyncAnthropicBedrock()` raise a `ValueError` when I create it?**

No AWS region was found. Both Amazon Bedrock clients, `AnthropicBedrock` and `AsyncAnthropicBedrock`, require one in v1 and no longer default to `us-east-1`. Pass `aws_region=` or set the `AWS_REGION` environment variable. `AWS_DEFAULT_REGION` and the boto3 session configuration for `aws_profile` are consulted as well, and the argument is checked first.